Before a remote MCP app goes to the Claude connector directory, its developer can check it against a pre-flight list whose every entry is described as a hard review criterion. That list is kept at `plugins/mcp-server-dev/skills/build-mcp-app/references/directory-checklist.md` in the anthropics/claude-plugins-official repository on GitHub. It ships as reference material for `build-mcp-app`, the `mcp-server-dev` plugin's skill for adding in-chat widgets to MCP servers.